**Does a mid-stream failure look the same to every kind of Claude client?** *I'm writing the on-call runbook, and I'd love one paragraph that covers all our services.*

You need two paragraphs, since the symptom depends on how each service calls the Messages API. A service that reads the HTTP stream directly sees the failure as one of the server-sent events, named `error`, with JSON data such as `{"type": "error", "error": {"type": "overloaded_error", "message": "Overloaded"}}`.

A service built on an Anthropic SDK never receives that event. The SDK ends the stream, and the code that was reading it gets an error instead. In the runbook, point direct HTTP clients to their `error` event handler, and point SDK services to the error handling around the code that reads the stream.